**What a clear and direct opening line tells Claude**

A clear and direct opening line, as taught in the Claude Academy course "Claude with Amazon Bedrock", gives Claude three pieces of information at once. The line "Generate a one-day meal plan for an athlete that meets their dietary restrictions" supplies each of them:

- The action to take: generate.
- The thing to create: a meal plan.
- The key constraints: one day, for an athlete, considering restrictions.